While asking Claude to find recent studies for a thesis chapter, a doctoral student sees it suggest linking an outside paper search service for his discipline. He hadn't asked for one and wonders whether something is misconfigured.

Nothing is wrong. With Claude Science, a set of plugins in Claude, Claude may offer connectors that search papers in a person's field when that person looks for papers. A connector lets Claude use an outside service, in this case one that searches the literature. The offer isn't guaranteed on every search, since Claude may or may not make it. To start a paper search with the **Claude Science** plugin, which finds and checks papers, he can ask in the chat: "Use Claude Science to review the literature on this topic."